A property manager asks Claude in a channel to pull open maintenance tickets from the company's in-house system. Claude answers that it can't use the credential. Rosa, the admin, is sure that the key was saved and is tempted to enter it again.

In Claude Tag, a saved custom connector credential may not have an allow rule that sends it yet, so Rosa checks that first. She goes to **Organization settings > Claude Tag** and opens the connector from the **Claude's connectors** tab, where custom connectors are listed under **Custom hosts**.

The connector has an **Access from** table. **Not enabled** there means that no allow rule sends the credential yet. Rosa clicks **Enable** and confirms. She then tests in a new thread, in a channel where the connector applies, by asking Claude for a small read against the API.